Listeners text a college radio station's request bot. Some ask for songs, and others just want to say hello to the DJ. The station's rule is one song added per reply, yet a message naming three tracks can bring back three calls to the queue tool. The bot must still be able to chat without queuing anything.

This is the "zero or one" case in the Claude API, where parallel tool use (several tool calls in one response) is on by default. Keep the `tool_choice` type at `auto`, its default, and add `disable_parallel_tool_use: true` inside that object:

```json
{"type": "auto", "disable_parallel_tool_use": true}
```

With this setting, a response never holds more than one tool call. A call isn't required either, so a listener's greeting can get a plain text answer with no tool involved.